**Cowork plugins**

Cowork plugins are bundles that tailor Claude to a particular kind of work inside Cowork, the Anthropic product where a user sets a goal and Claude delivers the finished result. Anthropic announced plugin support in a post titled "Customize Cowork with plugins." A plugin can hold any combination of four components: skills, connectors, slash commands, and sub-agents. Packaged together, these turn Claude into a specialist for the user's role, team, and company.